`stdout` is the single channel from which a client reads all server messages in the Model Context Protocol (MCP) stdio transport, specification version 2026-07-28. There are no per-request streams. The server writes three kinds of messages to it. The first is responses to client requests, correlated by JSON-RPC `id`. The second is notifications that relate to an in-flight request, such as `notifications/progress` and `notifications/message`. The third is notifications delivered for an active `subscriptions/listen` request.